Renaming one plugin is the only remedy when a Claude Code plugin and its dependency, or any two ids delivered by one install, resolve to the same folder. Changing the order of installation makes no difference. The rename must come from a maintainer of the marketplace catalog listing both plugins, or of either marketplace when the two are listed separately. The install is refused with `"<plugin>" was not installed: it would share its folder with "<other>"`.